**Q: I'm new to streaming Claude on Amazon Bedrock. I assumed everything in the stream would be text, but I'm seeing all sorts of labels. What are they?**

Those labels are event types. The stream returned by `converse_stream` yields several kinds of events, and each serves a different purpose. They include `messageStart`, `contentBlockStart`, `contentBlockDelta`, `contentBlockStop`, `messageStop` and `metadata`. For instance, `contentBlockStart` marks a new content block, while `contentBlockDelta` carries a chunk of the text that Claude generated. You can inspect them in Python by printing each item in the stream:

```python
response = client.converse_stream(messages=messages, modelId=model_id)

for event in response["stream"]:
    print(event)
```

For basic text generation, `contentBlockDelta` is the only type you need to care about.